**Q: Is there a standard way to hook AI models up to data sources and tools? Someone mentioned MCP, but I figured it was a closed, proprietary format.**

MCP is what you're looking for, and it is an open protocol. The name stands for Model Context Protocol, and it standardizes how applications provide context to large language models. Think of it as a USB-C port for AI applications: one unified way of connecting models to different data sources and tools. With MCP, AI systems can keep context consistent across interactions and reach external resources in a standardized manner. The concept is not unique to Claude, and the protocol's documentation is at https://modelcontextprotocol.io/.